**Threads in the Zoom Mail API**

Threads is a tag in the Zoom Mail API reference included in the rest-api skill of the Zoom plugin (anthropics/knowledge-work-plugins). It holds six operations on email threads, all under `/emails/mailboxes/{email}/threads`: list, get, delete, update through the `modify` path, trash and untrash.

```
GET    /emails/mailboxes/{email}/threads
GET    /emails/mailboxes/{email}/threads/{threadId}
DELETE /emails/mailboxes/{email}/threads/{threadId}
POST   /emails/mailboxes/{email}/threads/{threadId}/modify
POST   /emails/mailboxes/{email}/threads/{threadId}/trash
POST   /emails/mailboxes/{email}/threads/{threadId}/untrash
```